A build-failure bot should post a status update at each step while Claude repairs a broken script, so its developer needs to know the order of events. Take `claude-opus-5-6` on the Claude API, given the text editor tool (`str_replace_based_edit_tool`) and asked to fix a syntax error in `primes.py`.

The first response does not contain the fix. It has `stop_reason: "tool_use"`, a text block saying that Claude will look at the file, and a `tool_use` block with this input:

```json
{"command": "view", "path": "primes.py"}
```

Once the bot returns the file's contents in a `tool_result` block, `claude-opus-5-6` identifies the error and requests the edit:

```json
{
  "command": "str_replace",
  "path": "primes.py",
  "old_str": "    for num in range(2, limit + 1)",
  "new_str": "    for num in range(2, limit + 1):"
}
```

The bot can post "reading" on `view` and "editing" on `str_replace`.